**Why a well-formed marketplace name can still be refused**

Valid characters alone do not make a marketplace name acceptable in Claude Code. Two further kinds of name are turned away. One is a name that poses as an official Anthropic or Claude marketplace. The other is a word Claude Code holds back, for example the label used for plugins loaded into a session with `--plugin-dir`, which is `inline`. The rest of that reserved group is `builtin`, `skills-dir`, `synced` and `claude-plugin-test`. Running `claude plugin validate` on the `marketplace.json` file reports either kind as an Error.